`audit-xls`, part of the Pitch Agent plugin on the Claude marketplace, audits a spreadsheet for formula accuracy, errors and common mistakes. The listing gives it three possible scopes: a selected range, a single sheet or the entire model. It also includes financial-model integrity checks, among them "BS balance", which means checking that the balance sheet balances.